**How to add the Anthropic Java SDK to a project and create a client**

The Anthropic Java SDK, which calls the Claude API from Java, is published under the group `com.anthropic` with the artifact name `anthropic-java`. A Maven project declares version 3.24.0 in its POM like this:

```xml
<dependency>
    <groupId>com.anthropic</groupId>
    <artifactId>anthropic-java</artifactId>
    <version>3.24.0</version>
</dependency>
```

A Gradle build needs a single line for the same library:

```groovy
implementation("com.anthropic:anthropic-java:3.24.0")
```

Once the dependency resolves, the next step is a client. Two imports are involved, and they come from different packages. The variable's type, `AnthropicClient`, is in `com.anthropic.client`, while `AnthropicOkHttpClient`, the class that produces the client, is one level deeper in `com.anthropic.client.okhttp`.

```java
import com.anthropic.client.AnthropicClient;
import com.anthropic.client.okhttp.AnthropicOkHttpClient;

AnthropicClient client = AnthropicOkHttpClient.fromEnv();
```

This call is the default way to construct a client, and it is the one to prefer for local development, since no key is hardcoded in the program. `fromEnv()` takes no arguments because it finds credentials in the environment. Any one of three things can supply them:

- the `ANTHROPIC_API_KEY` environment variable,
- the `ANTHROPIC_AUTH_TOKEN` environment variable,
- a profile created with `ant auth login`.

A developer who has signed in with `ant auth login` can therefore run the same Java line as a colleague who exports `ANTHROPIC_API_KEY`, and the code does not change between the two setups.